**Cleaning up orphaned volumes after a sandbox chart reinstall**

Files are lost for good when a volume is deleted, so the last step of a self-hosted Claude Managed Agents sandbox chart reinstall on GKE has a narrow scope. Orphans come from sandboxes that were removed before the owner-reference update ran. To find them, set the output of `kubectl -n cma get pvc` beside that of `kubectl -n cma get sandboxes`. A volume qualifies for deletion only if its sandbox is absent from the second list and its name has the form `workspace-<sandbox-name>`.